**`auto` tool choice: cases that get a direct answer**

`{"type": "auto"}`, the default `tool_choice` in the Claude API, leaves room for replies with no tool call. A model such as Claude Opus 5.6 responds directly in three kinds of situation: stable knowledge, creative tasks, and conversational turns. Server tools, which run on Anthropic's infrastructure, add a further detail, because each of them has its own trigger boundary for when Claude calls it.